**How to add request spans and the system TLS library to a Rust client for Claude**

Suppose a Rust application already calls the Claude API through the Anthropic Rust SDK (the `anthropic` crate, in beta), and the operations team has two requests. Claude calls should appear in the application's OpenTelemetry traces, and connections should use the TLS library of the host system. Each request is met by a Cargo feature, an optional piece of the crate that you enable by name.

**Step 1: enable spans.** The general command for any feature is `cargo add anthropic --features <feature>`. For tracing, run:

```bash
cargo add anthropic --features opentelemetry-0_33
```

**Step 2: register a tracer provider.** Once the feature is on, each request that the SDK makes produces one span. The span goes to the OpenTelemetry tracer provider that your application registers, so that registration belongs in your code. The `telemetry` entry in the reference at https://docs.rs/anthropic shows the setup.

Spans are separate from logging. The SDK writes logs through the `tracing` crate, and you can see each request and response by adding a subscriber such as `tracing_subscriber::fmt::init()` and running with `RUST_LOG=anthropic=debug`.

**Step 3: swap the TLS library.** Run:

```bash
cargo add anthropic --features native-tls
```

With `native-tls`, the system's TLS library takes over the job from rustls. A project that is content with rustls can skip this step.

**Step 4: look up anything else you need.** Besides these two, the features include `admin`, `schemars`, `test-util`, `bedrock`, `aws`, `vertex`, `google-cloud` and `foundry`. Those ten names are not the whole set, and the docs.rs reference for the crate lists the rest.